Two notices about the same ski resort reach a lift-operations software vendor minutes apart, and the developer wonders which one to believe before updating the account screen. The vendor offers Enterprise Frontier Safeguards (EFS) to resorts and subscribes to the `user_profile.program_status_updated` organization webhook event on Claude Platform.

The handler doesn't need to choose, because each event is only a signal that the customer's status might have changed. The field `data.user_profile_id` names the user profile that represents the resort. The handler retrieves that profile and acts on its `programs.efs` value, spelled `Programs.Efs` in C# and Go.

The retrieved status can be newer than the event that prompted the lookup, so the profile is what drives the account screen. If the retrieval returns a 404 error, the user profile was deleted.